**Race results posted before the photo finish was reviewed**

A cycling club's results page parses Claude's JSON standings and publishes them immediately. Twice, standings went up while the slow finish-line image review was still in progress. The app uses structured outputs on the Claude Messages API, with the review as an async tool.

Structured outputs are supported with async tools, but Claude can end its turn while a call is running. A JSON response therefore isn't always the final answer, however well it matches the schema. Two remedies exist. The developer can give the schema a field that says whether the work has finished and publish only when it says so. Alternatively, the app can check its own list of running calls before treating the response as final, holding the standings back while the image review is still open.